**Claude Desktop keeps asking "Apply settings from your organization?"**

*Q: Every time I open Claude Desktop for Claude for Government, a window asks **Apply settings from your organization?** When I close it, the whole app quits. Is it broken?*

A: The app is waiting for your approval. That window appears after sign-in or at every launch when two things are true: the bootstrap address (the setting telling the app where to reach Claude for Government) was entered in the app or set per user, for example under `HKEY_CURRENT_USER`, and you haven't yet clicked **Allow**. Dismissing the window can quit the app.

Look at the address shown before answering. If it is not on your agency's host, have the bootstrap address configured on that device checked.